# Worked example: a stopped machine and a rejected lot

This hypothetical morning shows how skills in Anthropic's Claude for Manufacturing plugin, a reference implementation that is not actively maintained, would handle two related problems.

A supervisor asks, "what's wrong with cell 3?" The request goes to `breakdown-diagnosis`, which reads the sensor window leading up to the failure, the repair history with the notes technicians wrote when closing tickets, photos from the floor, and the manufacturer's troubleshooting tree. Its answer opens with safety implications. Likely causes follow in ranked order, with the cheapest test that distinguishes them and a drafted preventive-maintenance change. Had the supervisor wanted a plant-wide view, batch mode would rank every machine by how much pain it causes.

Next, a quality engineer says, "The inspector rejected this lot". `ncr-writeup` writes the nonconformance report (NCR), citing the violated requirement to a document and page. It shows how it arrived at the number of suspect parts and places them across all five locations, keeping unchecked locations from reading as clear. A search of prior NCRs reveals whether this is a repeat and whether the previous fix held. Suppose some of the parts are already at a customer: the skill then drafts the notification against its contractual clock, unprompted.

Two dashboards track the aftermath. The Quality Register, kept by the NCR and 8D (corrective action report) skills, lists every open corrective action and puts customer notification clocks at the top. The Operations Command Center, one per site, is published to the user's Claude artifact store by `daily-production-report` when it runs as the morning pulse. Each later run updates that same page with the day's numbers and 14- and 30-day trends. Neither page is shared until the user shares it, and "updated" is reported only after the publish has actually returned.